The preferred flow of testdino-manual-tests, the TestDino plugin's skill for manual QA cases and suites, continues in three steps once the `projectId` is known. First, `list_manual_test_suites` finds the destination suite when that is needed. Next, `list_manual_test_cases` or `get_manual_test_case` is used to inspect existing cases. Edits come last and are made with `create_manual_test_case`, `update_manual_test_case`, or `create_manual_test_suite`.